An IT consultant is drawing up an inventory for a client that wants to connect its accounting system to an AI assistant. The client has asked exactly which operations the link exposes, by name.

The Pennylane connector for Claude, which gives read-only access to Pennylane accounting data, lists 24 tools. Sixteen of them are "get" tools:

```
get_changelog
get_company
get_context
get_customer
get_customer_invoice
get_entry
get_financial_report
get_journal
get_ledger_account
get_product
get_supplier
get_supplier_invoice
get_supplier_payment
get_tax_returns
get_transaction
get_vat_returns
```

The other eight have names beginning with "list". For the inventory, the consultant can note that the "get" group includes get_tax_returns and get_vat_returns as separate tools, and that the connector as a whole can't create, modify or delete data or move money.